You don't have to write every trusted repository, bucket, and domain for Claude Code's auto mode classifier by hand. Claude Code can produce a draft of the `autoMode.environment` list, occasionally with rule entries as well, using what it finds in the current project and the sessions you recently ran there. The draft is saved to `~/.claude/settings.json` if you accept it, and `claude auto-mode config` then shows the outcome. The command that starts this process at the Claude Code prompt is `/auto-mode-setup`.